On a Docker Compose deployment of a Claude Enterprise MCP tunnel, moving to a new certificate authority (CA) that setup added happens on the first host. A Helm deployment makes the same move in its Kubernetes cluster. Either way, the certificate check in this repair runs with OpenSSL 3. The repair is needed after a working install loses its stored CA, and research preview tunnels must be on release 3.0.0 or later to follow it.